**My job is set for Fridays at 8 PM and I'd rather not wait until Friday to find out I misconfigured it. Can I fire it now?**

Yes, use a manual run. For a scheduled deployment in Claude Managed Agents (beta, header `managed-agents-2026-04-01`), which normally creates sessions on its cron schedule, a manual run creates a session immediately. It is the way to test a deployment before committing to the schedule.

Python SDK, where `deployment` is your deployment object:

```python
client.beta.deployments.run(deployment.id)
```

The HTTP route is `POST /v1/deployments/{deployment_id}/run`. The attempt is written as a deployment run record with `trigger_context.type: "manual"`, which distinguishes it from scheduled firings. Manual runs work even while the deployment is paused, so you can keep the schedule paused during testing.